# Glossary: terms in a programmatic tool calling response

Programmatic tool calling is the Claude API feature in which Claude writes Python that calls a developer's tools from inside a code execution container. It needs the code execution tool at version `code_execution_20260120` or later and a supported model, such as `claude-opus-5-6`.

**`allowed_callers`.** This tool definition field lists the contexts that can call the tool. Leaving it out equals `["direct"]`, which guides Claude to call the tool itself. The value `["code_execution_20260120"]` guides Claude to use the tool only from code. Claude is strongly steered by the setting, but the API does not hard-block direct calls.

**Pause.** When the running script reaches one of the developer's tools, the API responds with `"stop_reason": "tool_use"` and a `container` object.

**`server_tool_use` block.** In a paused response, the block named `code_execution` carries Claude's script in `input.code`. The pending call sits beside it in `content` as a `tool_use` block.

**`caller`.** Every `tool_use` block has this field. It reads `{"type": "direct"}` for traditional tool use and `{"type": "code_execution_20260120", "tool_id": "srvtoolu_abc123"}` for a call made by code.

**`tool_id`.** Found inside a programmatic `caller`, it repeats the `id` of the `server_tool_use` block whose run made the call.

**Container.** The feature has no container type of its own and runs in the code execution tool's containers. Each one expires 30 days after it was created.

**Checkpoint.** About 5 minutes of inactivity causes a container to be checkpointed. A request that carries its ID inside the 30-day window restores it.

**`expires_at`.** This timestamp accompanies the ID in the `container` field, as in `{"id": "container_xyz789", "expires_at": "2026-01-20T14:30:00Z"}`. It is a shorter rolling value, so the 30-day limit cannot be read from it.